`usage.speed` sits beside the token counts in a Claude Messages API response and holds either `"fast"` or `"standard"`, the speed at which the request was served:

```json
"usage": {
  "input_tokens": 8,
  "output_tokens": 12,
  "speed": "fast"
}
```

In the Anthropic Python SDK the value is read as `response.usage.speed`. The field describes one response. Tracking fast mode usage and costs for a whole organization is the job of the Usage and Cost Analytics API.